**Q: Cheat sheet, please: which numbers do I need to remember when sizing the main file of an Agent Skill for Claude?**

Three numbers apply to `SKILL.md`, the main file of an Agent Skill:

| Part of `SKILL.md` | Limit |
|---|---|
| Frontmatter `name` | 64 characters maximum |
| Frontmatter `description` | 1,024 characters maximum |
| Body | Under 500 lines |

The frontmatter is the YAML block holding the Skill's metadata, and its two character caps are validation rules. The line count is a different kind of limit: it is a recommendation for optimal performance. Watch the units, since the two frontmatter fields are measured in characters while the body is measured in lines. A body that outgrows the recommendation should be split into separate files that Claude reads only when a task needs them.